Which component has the environment key when Claude Managed Agents (beta) sessions run as pods on your Kubernetes cluster? Only the dispatcher does; the sandbox pods don't hold it. Those pods each get separate resource limits and a separate filesystem, gVisor is what they run under, and network policies stand in front of them. This is the isolation design of `cma-sandboxes`, Anthropic's Helm chart for one sandbox per session.